`thinking` blocks are the content blocks in a Claude API response that come from Claude's thinking. During tool use, the `thinking` blocks of the last assistant message must be passed back to the API. The way to preserve them is to return the response's entire `content` array, with no changes, as the assistant message, followed by the tool result. In the Anthropic Python SDK, where `response` is the earlier reply and `tool_results` is the list of `tool_result` blocks, those two messages look like this:

```python
{"role": "assistant", "content": response.content},
{"role": "user", "content": tool_results},
```